**For per-turn effort on a system message, the options are low, medium and high, aren't they? I want to go as deep as possible on one hard question.**

There are two levels beyond those three. In the beta Messages API (`POST /v1/messages`), the `effort` field in a `role: "system"` message's `output_config` accepts five values: `low`, `medium`, `high`, `xhigh` and `max`. It sets how much effort the model should put into its response, and fields in this `output_config` apply per turn.

```json
{"role": "system", "output_config": {"effort": "max"}}
```

Expect a trade-off in time. Higher effort levels may result in more thorough analysis, but they take longer. The field is optional and may also be `null`.